**Analytics tells me how many artifacts we create, but I want to know if anyone views or reuses them on Explore. Where's that?**

That information sits in your organization settings instead of the Analytics pages. On Claude Team and Enterprise plans, owners can open Organization settings > Artifacts and look at Explore usage, which covers views and reuses of artifacts on Explore. Analytics > Claude Chat handles the creation side: artifacts created per day, the percentage of users with 1 or more artifact, and the top 10 users by artifacts generated.